**What fields come back from the effective spend limits list? I'm defining a table schema.**

`GET /v1/organizations/spend_limits/effective`, part of the Claude Enterprise Spend Limits API, needs the `read:spend_limits` scope. It returns a `data` array with one row per current member, plus a top-level `next_page` cursor:

```json
{
  "data": [
    {
      "scope": { "type": "user", "user_id": "user_01AbCdEfGh" },
      "actor": {
        "type": "user_actor",
        "user_id": "user_01AbCdEfGh",
        "name": "Jane Smith",
        "email_address": "jane@example.com",
        "deleted": false
      },
      "amount": "50000",
      "currency": "USD",
      "period": "monthly",
      "source": { "type": "seat_tier", "seat_tier": "enterprise_standard" },
      "spend_limit_id": "spl_01XyZaBcDeFgHiJkLmNoPq",
      "period_to_date_spend": "31402.5"
    }
  ],
  "next_page": "page_..."
}
```

`actor` describes the person, and `source` names the level that the limit resolved from, here a seat tier. Monetary values are strings in minor units (cents for USD), and your `amount` column must allow null, which means unlimited.